Farah is debugging sign-in for an HTTP Model Context Protocol (MCP) server. With the Auth pane focused in the MCP Inspector's TUI client (its terminal interface), she presses `s` to jump to Tasks, and her connection drops instead.

Some letters in the TUI change meaning with the focused pane:

- `s` normally opens Tasks, but while the Auth pane is focused it clears OAuth state, which also disconnects a live connection.
- `e` normally opens Events, but while the Info pane is focused it edits the roots the client advertises.
- `c` connects only a disconnected server. While the Info pane of a connected server is focused, it refreshes the Server Card, so the two uses never collide.

Neither `s` nor `e` switches tabs from those panes. Farah can move focus to the tab bar with `Tab` or `Shift+Tab` and switch tabs with the `Left` and `Right` arrows.